"Install as app" is a Claude feature that Anthropic announced on November 24, 2026. It lets people use Claude artifacts, the outputs Claude builds such as charts, webpages and small tools, to create, run, and share desktop apps. At the time of the announcement the feature was rolling out in beta, and it was offered in the Claude apps for two operating systems: Claude for Mac and Claude for Windows.